**Where do I set the media type on a document in the Anthropic Go SDK? I'm hunting for one constructor per file kind and can't find them.**

You don't set it yourself, and you don't need a constructor per kind. The Go SDK for the Claude API has one generic helper, `anthropic.NewDocumentBlock`, for PDF and document input. It accepts any document source type, meaning the struct that says where the content comes from. The `MediaType` and `Type` fields on that source are filled in automatically, so you supply only the content:

```go
b64 := base64.StdEncoding.EncodeToString(pdfBytes)
block := anthropic.NewDocumentBlock(anthropic.Base64PDFSourceParam{Data: b64})
```

Here `pdfBytes` holds the raw PDF. Pass the resulting block to `anthropic.NewUserMessage` alongside a text block with your instruction.